**Three odd Zoom API failures: meeting creation dies at 100, parallel deletes error out, and we hit a daily limit we didn't expect. Known causes?**

All three are listed as common gotchas in the rate-limiting guide of the partner-built Zoom plugin (Anthropic's knowledge-work-plugins repository). Meeting creation stopping at 100 per day is the per-user limit, and the fix is to distribute creation across multiple hosts. Errors from concurrent DELETE requests go away when you serialize DELETE operations on the same user, sending them one after another. The surprise daily limit comes from a shared quota: requests in Zoom's Heavy and Resource-Intensive rate-limit categories count against the same daily allowance, so usage in one category reduces what is left for the other.